**Is `phases` on `workflow_run.created` just an array of strings? I typed it as `list[str]` in Python.**

That type is too narrow. In Claude Managed Agents (beta), the `phases` field of `workflow_run.created` lists the phases that a dynamic workflow declares, and every entry has three fields: an `id`, a `name` and a `description`. If you hold the list as plain dictionaries in Python, an index by id is handy:

```python
def index_phases(phases):
    return {p["id"]: (p["name"], p["description"]) for p in phases}
```

The list can be empty. Today it has all of a run's phases, but the API doesn't promise that. Your code should accept a started phase that isn't in the list, as well as listed phases that never start.